**We fell back to a fresh thread after a `thread_` error. Since it's a clean start, can I change request fields freely and reuse the slim continue body?**

Neither works. With Resumable Messages (a Claude API beta), the slim body belongs to the thread continue request, which omits `system` and `tools`. Resuming with the full conversation after an `error_code` that starts with `thread_`, whether in a new thread or without `thread`, needs all of these:

- `system` and `tools`
- the earlier turns
- the complete blocks of the paused turn
- the same token
- the same beta headers

A new thread also isn't a clean start for the turn you are resuming. The limit on which fields can change applies there just as it did before.